A bakery owner about to hire her first operations manager wonders what she would actually receive if she asked Claude for help with hiring. Anthropic's Small Business plugin, in the GitHub repository anthropics/knowledge-work-plugins, includes a skill called job-post-builder, and its reference worked example shows the expected output for a made-up Senior Product Manager hire on a payments team.

That output is a hiring packet of three Word documents: a job post (`Senior-PM-Job-Post.docx`), an interview guide (`Senior-PM-Interview-Guide.docx`) and an offer letter (`Senior-PM-Offer-Letter.docx`). Together they cover advertising the role, assessing candidates and making the offer. Her role differs from the sample, but the example shows the shape of the packet. The plugin states that it does not provide financial, tax, legal or HR advice, and that outputs should be reviewed by the user and, where appropriate, a qualified professional before use.